**How do I make my Managed Agents agent think harder? I'm passing `model="claude-opus-5-6"` and see nowhere to put effort.**

A plain model ID string has no room for it. In Claude Managed Agents (beta), the effort level belongs inside the object form of the agent's `model` field. This Python SDK call creates an agent at `high` effort:

```python
agent = client.beta.agents.create(
    name="Coding Assistant",
    model={"id": "claude-opus-5-6", "effort": "high"},
    system="You are a helpful coding agent.",
)
```

There are five level strings: `low`, `medium`, `high`, `xhigh` and `max`. You can write `effort` as one of those strings or as an object, for example `{"type": "high"}`. If you leave `effort` out when creating the agent, the response fills in a default for it.